**I've been avoiding `/clear` in my Claude Agent SDK app because I thought it deletes the conversation for good. Does it?**

It doesn't delete it. The `/clear` command resets the conversation to an empty context, which means the prompts you send afterwards start with no prior conversation history. The earlier conversation remains on disk.

To go back to it, pass that conversation's session ID to the `resume` option. Keep the session ID around if you expect to return.

Compare this with `/compact`, which summarizes older messages and preserves important context. Choose `/clear` when the next prompts should start from nothing, and `/compact` when you want a smaller history of the same conversation. Like other commands in the SDK, you run `/clear` by starting your prompt string with it.